**Reading locations in Claude API citations**

The citations feature of the Claude Messages API attaches pointers to the passages that support Claude's claims. To resolve a pointer, an application needs to know which document is meant and where the passage lies inside it.

The field `document_index` identifies the document. Counting starts at 0 and runs over every document content block in the request. The count continues across messages, so if the first user message holds two documents and a later message adds another, the later one has index 2.

Location ranges depend on the document type, and all of them exclude their end value:

| Range | First value | End |
| --- | --- | --- |
| Character indices | 0 | exclusive |
| Page numbers | 1 | exclusive |
| Content block indices | 0 | exclusive |

Content block indices refer to positions in the `content` list of a custom content document.

For a plain text document, a citation has the type `char_location` and sits in the `citations` array of a response `text` block. Given the document "The grass is green. The sky is blue.", one citation looks like this:

```json
{
  "type": "char_location",
  "cited_text": "The grass is green. ",
  "document_index": 0,
  "document_title": "My Document",
  "start_char_index": 0,
  "end_char_index": 20
}
```

The passage covers characters 0 through 19. Character 20 is where the second sentence begins.

These locations always point into the document's `source` content, the only part that can be cited. The optional `title` and `context` fields reach the model but never serve as cited content, even though the title is shown above as `document_title`.